Arriving in a busy outage channel, Hannah, a product manager at a travel site, checks the pinned messages first. In past incidents she found several stale pins and could not tell which one was current.

The claude-tag-oncall plugin for @Claude Tag in Slack keeps one live pin per incident and passes it along. When an investigation starts, its status message is pinned as that one live pin, superseding the init-time pin from when the channel was set up. Because the status message is edited in place as steps complete, the pin Hannah opens shows progress so far. If the incident closes with a postmortem, the written account produced after mitigation, the postmortem's pinned post supersedes the status pin in turn.